**Q: I opened the `SKILL.md` for my local Claude Code Desktop scheduled task expecting a cron line I could tweak. Which frontmatter key sets the schedule?**

None of them, because the schedule isn't kept in that file. A local scheduled task's `SKILL.md` has YAML frontmatter for `name` and `description`, and the body is the prompt:

```markdown
---
name: dependency-audit
description: Weekly dependency update check
---

Check this project's dependencies for available updates and summarize them.
```

The schedule, the folder the task runs in, and whether the task is enabled all live outside the file. Change those through the **Edit** form on the task's detail page, or ask Claude to do it in a local Desktop session.